`cloudflared` is one of the two tunnel stack services in the Docker Compose quickstart for Claude Platform MCP tunnels (research preview). It uses a digest-pinned `cloudflare/cloudflared` image, takes the tunnel's token from the `TUNNEL_TOKEN` environment variable, and shares the network of the proxy service, `mcp-proxy`.

```yaml
cloudflared:
  image: cloudflare/cloudflared@sha256:0e56c13c7058fcef9c4f0e7d83372f82330548dbf8f8b366f3d8b506526d93b2
  command: tunnel --no-autoupdate run --url http://localhost:8080
  environment:
    - TUNNEL_TOKEN
  network_mode: "service:mcp-proxy"
  restart: unless-stopped
```